**Design note: an organization monitoring service on the Anthropic Java SDK**

*Goal.* Receive webhook events, which are notifications delivered to an endpoint we register, about our organization's state, and give administrators a few actions beside them.

*Events.* SDK support came in three steps. Version 3.7.0 (2026-11-09) added `user_profile.program_status_updated` and accepted it on organization webhook endpoints. Version 3.10.0 (2026-11-17) added events for external key failure and recovery, and 3.13.0 (2026-11-23) did the same for external storage. Both groups report failure and recovery, so the service opens an alert on the former and closes it on the latter.

*Actions.* Signing organization members out everywhere has been supported since 3.6.0 (2026-11-05). Claude Code managed settings joined the Admin API in 3.11.0 (2026-11-19). External Storage, added in 3.13.0, belongs to the Admin API beta, so we keep those calls in a separate module.

*Billing signals.* Applications that report errors to this service may send codes from 3.10.0: `contract_spend_limit_reached` on messages, `user_profile_billing_not_authorized`, and the codes for linked billing refusals. That release also supported the `billing_policy` request parameter in beta, which this design does not use.

*Out of scope.* Version 3.14.0 (2026-11-24) added compliance review cases, notices and items, Google-managed data controls for Google Cloud projects as well as for user profiles, and a shorthand for the service account target of a federation rule. The service needs none of them.

*Decision.* The minimum version is 3.13.0, set by the external storage events.